**Q: After years of running a book, what I want is one view showing which legs of my argument are holding up and which are slipping. Does thesis-tracker give me that?**

The thesis scorecard does. In Anthropic's anthropics/financial-services repository, the thesis-tracker skill has Claude maintain a running table with one row per pillar, the skill's term for a supporting argument of an investment thesis. The columns are Pillar, Original Expectation, Current Status and Trend. The skill's own sample rows use the trend labels Stable, Concerning and Watch:

```markdown
| Pillar | Original Expectation | Current Status | Trend |
|---|---|---|---|
| Revenue growth >20% | On track | Q3 was 22% | Stable |
| Margin expansion | Behind | Margins flat YoY | Concerning |
| New product launch | Pending | Delayed to Q2 | Watch |
```

The scorecard is step 3 of the workflow and is included in the final thesis summary.